**When Claude isn't in the channel you want to fork into**

Suppose you want to continue a Slack thread in another team's public channel, but Claude has never been added there. Claude Tag's `!fork` command needs both you and Claude to belong to the destination, so membership comes before the fork. Bring Claude into that channel with `/invite @Claude`, then go back to the public-channel thread and send the command:

```text
@Claude !fork #channel <prompt>
```